**I've got a task ID from Zoom Revenue Accelerator's CRM side. Am I right that there's an endpoint I poll for the result?**

Yes. The CRM tag of the Zoom Revenue Accelerator API has an operation for this, summarized as "Poll async task result". Its operation ID is `getAsyncTask`, and it is a GET request with the task's ID in the path:

```
GET /zra/crm/tasks/{taskId}
```

Replace `{taskId}` with your ID and call the path on the base URL `https://api.zoom.us/v2`. The Revenue Accelerator reference in the Zoom plugin of anthropics/knowledge-work-plugins lists it as one of the 12 CRM operations, and it is the only one of them whose path takes a parameter.